What is being triaged gets recorded first: the exact trademark, whether it is a word, design or composite mark, its goods/services, Nice class numbers, jurisdictions, and the likelihood-of-confusion test chosen (du Pont, Polaroid, Sleekcraft or other) along with why it fits. Those fields form the Proposed mark section. Five more follow it: Knockout issues, Similar marks check, Confusion factors flagged for attorney review, Recommended next steps and Citation verification. Together they make up the memo template of `/ip-legal:clearance` in Anthropic's claude-for-legal GitHub repository.